**Add Federation Rule Workspace and List Federation Rule Workspaces**

Add Federation Rule Workspace and List Federation Rule Workspaces are beta endpoints of the Claude API. The first adds a workspace to a federation rule, and the second lists that rule's workspaces. They share a path and differ by method:

```
POST /v1/organizations/federation_rules/{federation_rule_id}/workspaces
GET /v1/organizations/federation_rules/{federation_rule_id}/workspaces
```

Both require an OAuth access token with the `org:admin` scope, and Admin API keys are not accepted.